After a repository cleanup, a DevOps contractor needs to know where a client's GitHub organization now keeps its approval rules. The log entry he pulled has a null where he expected a repository number, and he assumes the record is incomplete.

The null has a meaning. His entry is a `claude_code_approvals_org_policy_updated` activity from the Claude Compliance API activity feed (GET `/v1/compliance/activities`), logged when an admin changes the Claude Approvals organization policy setting for one GitHub organization. Its `github_repository_id` field is the numeric GitHub ID of the repository that holds the policy after the update. The field is null when the policy is in the GitHub organization's own `claude-config`.

A number would have sent him to look up that repository by its GitHub ID. With null, he looks in the organization's `claude-config`. A separate field, `enabled`, says whether the policy applies at all.